The `admin` feature of the `anthropic` crate enables the Claude Admin API, which manages an Anthropic organization, in the Rust SDK. After it is added, members are listed through `client.beta().organization().users().list(...)` with `UserListParams`. Calling `.auto_pager()` on the list request auto-pages through the results, and `.await` returns one page.

```bash
cargo add anthropic --features admin
```

```rust
client.beta().organization().users().list(UserListParams::new().limit(10))
```